For a teaching exercise, an instructor in developmental biology gives her class a short gene list and one narrow question: which biological processes do these genes take part in? Diseases, tissues and drugs are beside the point for this lesson, and she is looking for something aimed at just that question.

Enrichr MCP Server, a Model Context Protocol (MCP) server offered as a plugin in the Claude marketplace and made by Tianqi Tang, names such a feature on its listing. Under "GO Enrichment Analysis", the listing describes a "Specialized tool for GO Biological Process enrichment analysis". GO is also one of the kinds of gene set library that the server can reach among hundreds, but GO Biological Process is singled out with this specialized tool. As with the server's other output, only statistically significant results (adjusted p < 0.05) come back.